**`client.beta.sessions.archive`**

`client.beta.sessions.archive` is the Anthropic Python SDK method that archives a Claude Managed Agents session and releases its container. A session is a running agent instance inside an environment, doing one task and generating outputs. The method takes the session ID and is called after those outputs have been retrieved. In the Claude Cookbook data analyst example, it runs once `report.html` has been downloaded.

```python
client.beta.sessions.archive(session.id)
```